**Reviewing a teammate's PR that adds an MCP server to our Claude Enterprise tunnel. What should I look for in the proxy settings part?**

Check four things:

- **Location:** Proxy settings belong under `gateway.config` in chart values, or in `config/mcp-proxy.yaml` on Docker Compose.
- **Nesting:** A dot in a setting name means a nested key, so `upstream.tls.include_system_cas` is three levels deep.
- **Reuse:** If an `upstream` key already exists, the change goes inside it.
- **Removals:** Every route shares these settings, so the change must keep what the other servers need, such as CAs in the `ca_file` bundle or ranges in `upstream.allowed_ips`.

In chart values, correct nesting looks like this:

```yaml
gateway:
  config:
    upstream:
      tls:
        include_system_cas: true
```